The Android Meeting SDK reference in the Zoom plugin for Claude (`skills/meeting-sdk/references/android.md` in anthropics/knowledge-work-plugins) has a list headed "Common Forum Questions" with three entries. The first asks how to integrate the SDK with Gradle and resolve dependency conflicts. The second asks how to implement custom UI as opposed to the default UI. The third asks how to get audio, video or raw data access.